**Q: I gather the Claude for Financial Advisors compliance checklist catches more than performance hype, and that it looks at fee claims, tax claims and pushy wording too. Have I got that right?**

A: Yes, all three are among its language red flags. The SEC compliance checklist in Anthropic's Claude for Financial Advisors plugin, a snapshot as of July 2026, flags fee statements that omit material fee components, such as "we only charge X" when other costs exist. It flags tax or legal conclusions stated as certainties, such as "this is tax-free" without qualifiers or scope. Urgency or pressure tactics are the third item, and the example given is "act now before it's too late."